Ingrid administers laptops at a logistics company. She wants apps that start Claude Code to be able to tighten company policy but not loosen it. She turned on one lock for permission rules and assumed that it covered the rest.

It doesn't, because setting one lock doesn't restrict the others. With `parentSettingsBehavior: "merge"` deployed, host apps can supply parent settings, the settings passed when Claude Code starts. To keep those as close to restriction-only as Claude Code's filter supports, Ingrid adds all five `allowManaged*Only` locks:

- `allowManagedPermissionRulesOnly`
- `allowManagedMcpServersOnly`
- `allowManagedHooksOnly`
- `sandbox.network.allowManagedDomainsOnly`
- `sandbox.filesystem.allowManagedReadPathsOnly`

The locks go into the same sources as the merge opt-in, together with the allowlists they govern, such as `allowedMcpServers` and `allowedDomains`. A few parent-supplied keys, including `strictPluginOnlyCustomization`, pass the filter even with all five set.